An associate at a boutique firm ran an incoming demand letter through Claude yesterday, and this morning the partner wants the written analysis. The associate needs to know where the file was saved and what sits at the top of it.

With the ip-legal plugin from Anthropic's claude-for-legal repository, receive mode of `/ip-legal:cease-desist` writes its triage memo in Step 6 to this path:

```
<matter-folder>/cease-desist/inbound/<slug>/triage.md
```

If matter workspaces are turned off in the practice profile, the memo is written at practice level instead. The template opens with two items before the title. First comes a work-product header, taken from the `## Outputs` section of the plugin config, which differs by role as recorded under `## Who's using this`. Next comes a privilege inheritance block, a statement of the memo's privilege status picked by role and matter type.